A newsroom tool that suggests headlines used to force each reply's opening by writing its first words. On `claude-opus-5-6`, that final `assistant` message, known as a prefill, returns a 400 error, but editors still want a bare headline with no introduction.

In the Claude Messages API, the replacement is to end `messages` with a `user` message and move the requirement into the system prompt, the request's `system` field. It can describe an output format or ask for a direct answer to avoid a preamble. In Python:

```python
message = anthropic.Anthropic().messages.create(
    model="claude-opus-5-6",
    max_tokens=1024,
    system="Reply directly with one headline in plain text and nothing else.",
    messages=[{"role": "user", "content": "The city opens a new tram line on Monday."}],
)
```

A prefill fixed the opening, whereas a system prompt instruction gives no such guarantee. The tool should check the returned text in code before using it.